A contractor helping a hotel chain is about to delete Claude's link to the reservations API and rebuild it with a different scope. He assumes he can read the old settings off the screen as he goes.

Some of them aren't on any screen. Before removing a Claude Tag authorization server that will be connected again, he gathers its values from four places:

- **His own records**: the **Resource**, **Scope** and **Allowed API paths**, which the console doesn't show.
- **The server's row in the Authorization servers table**: the token endpoint, access bundle, allowed hosts, and the audience if the row shows one.
- **The connection's Edit connection dialog**: any **Methods** and **Path prefixes** limits.
- **The connection's row in the connector's Access from table**: where the connection applies.

He also confirms that the server's bundle can be chosen again, because the **Access bundle** list may not offer it.